Start, Build, and Scale are usage tiers that each come with a monthly spend cap on Claude Models on Google Cloud (Anthropic managed). Once an organization's spend reaches its tier's cap, API usage pauses until the next month. An organization that wants a higher cap, or wants access back before the month turns over, does so by requesting higher limits.